Fin is Anthropic's AI support bot, which users of Claude and the Claude Console chat with in the support messenger. Conversations with Fin have no impact on Claude usage limits and no impact on spend limits. A user can describe a problem to Fin and answer its follow-up prompts without that exchange counting against either limit.